**Q: WebFetch in my Claude Code cloud session fails on a host that won't resolve, though the site loads fine on my laptop. Why is Claude telling me to allow a domain?**

That advice comes from an improvement in Claude Code 2.1.312 (October 27, 2026). WebFetch is the tool Claude uses to fetch a web address, and in a cloud session an unresolved host may simply be one that lies outside the allowed network domains. The release reworded the WebFetch error to explain that possibility, so that Claude names the host you would need to allow. Note the hedge: the error says the host is possibly outside the allowed domains, which is a likely lead and not a confirmed cause. The improved message applied to cloud sessions.